**Scope of Claude Code managed settings**

Managed settings are the settings an organization deploys to every developer's machine, and they bind Claude Code only. Inside Claude Code they apply above user, project, local and `--settings` values, apart from a few security-sensitive exceptions where a stricter lower-level value still counts. Outside it they have no reach: a developer who calls the API from another tool isn't under them.